**Q: Minimum number of advisor calls per task under Anthropic's suggested coding prompt?**

Two, once a task is longer than a few steps. The suggested timing block for Claude's advisor tool (beta) asks the executor model to consult the higher-intelligence advisor model at least once before committing to an approach and once before declaring the work done.

Short reactive tasks are treated differently. When the tool output the executor just read dictates its next action, it doesn't need to keep calling. The block's reasoning is that the advisor contributes most of its value on the first call, before the approach crystallizes, so repeated consults on such tasks are unnecessary.